**Cache reads fell and I can't see why**

*Been running a Claude API agent with prompt caching for months. This week cache reads dropped in our usage numbers, and nothing in the recent commits explains it. Do I have to diff requests by hand?*

Try cache diagnostics, the feature that shows what changed when prompt cache reads drop for no visible cause. It helps to know the kinds of change that can restart the cache: a different model, different tools, an altered request setting, or an edit to something already sent in the conversation. Once you know what changed, hold that part of the configuration steady or switch to an append-only form, such as a mid-conversation system message instead of rewriting `system`. Then confirm in usage that reads have recovered.